**Scope of an Entra ID SSO/SCIM email mismatch**

Identifying the scope is the diagnostic step that decides where to fix a mismatch between the email SCIM provisioned in Claude and the email SSO sends from Microsoft Entra ID. When most or all provisioned people share the same format mismatch, the problem is systemic and belongs to the SCIM attribute mapping config. When only one or two people are affected, their user profiles should be checked directly in Entra. The step applies to Enterprise plans and Console organizations using SCIM provisioning.